`updated_at` in the `anthropic_telemetry_destinations` data source (Anthropic Terraform provider) is the time of the last change to a telemetry destination's configuration or state. Changes to `delivery_health`, the most recent delivery results, leave it alone. An update that sets a header value always changes `updated_at`, even when the value is the same as before. Adding or removing a single workspace on the destination's list doesn't change it, while an update that changes the list does.